# Questions about the reviewer's service directory

The Claude Cookbook's scheduled repository reviewer, `scheduled_review.py`, is a Python Claude Agent SDK script that runs from a service directory of its own, such as `/srv/reviewer`, and takes the repository to review as its argument.

**Why was my trial run `python scheduled_review.py demo_repo` refused?**
Run from the recipe's own directory, the sample repository sits inside the directory that holds the script. The script stops at startup with a usage line carrying `reason=repository-inside-service-directory`.

**What is wrong with that layout?**
The script, by default, denies itself `Read` access to the service directory so that the API key file stored there cannot end up in a finding. A repository in that directory would fall under the same denial and the review would see nothing, so the layout is rejected outright.

**Can the service directory live inside the repository instead?**
No. That nesting is refused with `reason=service-directory-inside-repository`. Keeping the directory outside means that a branch switch or clean checkout cannot remove the session file, `.last_review_session`, and that the reviewer never reads it as part of the codebase.

**I installed the SDK in the notebook. Is that enough for cron?**
It is not. `%pip install` affects the notebook's environment only, and cron uses the interpreter named in the command. Give the service directory a virtual environment:

```bash
python3 -m venv .venv
.venv/bin/pip install "claude-agent-sdk>=0.2.140"
```

**The script fails at its very first import. What should I check?**
Check the interpreter version. The `python3` that built the environment must be 3.11 or later.

**If the script cannot read the key file, does the file still need permissions?**
Yes. Create it empty and restrict it before the key goes in, with `touch /srv/reviewer/reviewer.env && chmod 600 /srv/reviewer/reviewer.env`. Leave the key out of the crontab line too, because listing the crontab reveals it.